**Design note: columns for storing legacy Claude API cost items**

A table that stores rows from `GET /v1/organizations/cost_report`, the legacy cost report of the Claude API, needs most of its descriptive columns to be nullable. The loader described here requests the report with `group_by[]` set to `"description"`, because `description` and `cost_type` are `null` without that grouping.

**Cost type.** `cost_type` takes four values: `"code_execution"`, `"session_usage"`, `"tokens"` and `"web_search"`. It separates token costs from the three non-token kinds.

**Token-only columns.** Five fields have values only when the request groups by description and the cost is a token cost. A row for code execution, session usage or web search leaves them `null`.

| Field | Values |
|---|---|
| `context_window` | `"0-200k"`, `"200k-1M"` |
| `service_tier` | `"batch"`, `"standard"` |
| `speed` | `"standard"`, `"fast"` |
| `token_type` | five values, listed below |
| `model` | a model name |

`model` cannot be made mandatory even on token rows, since it is also `null` for token costs with no model ID.

**Token type.** The column must accept `"uncached_input_tokens"`, `"output_tokens"`, `"cache_read_input_tokens"`, `"cache_creation.ephemeral_5m_input_tokens"` and `"cache_creation.ephemeral_1h_input_tokens"`. The two cache creation values contain a dot.

**Inference geo.** `inference_geo` is `"global"`, `"us"` or `"not_available"`. It matches the `inference_geo` parameter of the requests that incurred the cost if that was set, and otherwise the workspace's `default_inference_geo`. The string `"not_available"` and `null` must be stored as different things. The string marks a model that does not support specifying `inference_geo`, while `null` is what the field always holds when the report is not grouped by inference geo.